**Need a Claude Code config: worktrees from my current branch, shared `node_modules`. Example?**

Put this in a Claude Code settings file, such as `.claude/settings.json` in the project:

```json
{
  "worktree": {
    "baseRef": "head",
    "symlinkDirectories": ["node_modules"]
  }
}
```

Each sub-key handles one half of your request. With `"baseRef": "head"`, new git worktrees branch from your current local `HEAD` instead of the default starting point, `origin/<default-branch>`. The `symlinkDirectories` entry links `node_modules` from the main repository into each new worktree, so that directory isn't duplicated on disk. Both sub-keys sit inside the same `worktree` object, and the directory path is relative to the repository root.